When a user doesn't know how to find a brand's numeric Facebook page ID, or would rather not, the work does not stall. The parts of the request that don't need the brand go ahead, and the user is told the brand can't be added in this turn. Looping back with repeated requests for the ID is ruled out. This skip behavior is what the QuickDesign skill instructs Claude to do for brands missing from Spy Brands, QuickDesign's competitor ad library.